Rafael handles purchasing for an importer of kitchen equipment. A new supplier has sent three separate PDFs in a language he doesn't read, along with a tax number and address he would like checked, and his boss wants to see what falls due soon.

All of these tasks appear in the capability list of the PaperOffice plugin from the Claude marketplace. For PDFs, PaperOffice says Claude can redact personal data, translate, convert, merge and compress them. For checking details, Claude can validate VAT IDs, addresses, email addresses and phone numbers. For the bigger picture, it can get overviews of document volumes, due dates, finances and audit findings.

With the company's PaperOffice account connected, Rafael can ask Claude to translate and merge the three files, validate the supplier's VAT ID and address, and give an overview of due dates.